Gabriel's travel-planning server speaks the Model Context Protocol (MCP). It asks the client to have an LLM answer trip questions, and he wants the model to be able to look up the weather while it works. With one client the request succeeds, and with another it comes back as an error.

The relevant parameter is `tools` on `sampling/createMessage`. It is optional and holds an array of `Tool` objects that the model may use during generation.

The error is required behavior. If a request provides `tools` but the client has not declared `ClientCapabilities.sampling.tools`, the client MUST return an error. Gabriel should check for that capability and include `tools` only when it is declared. All of this is from protocol version 2026-07-28, where sampling is deprecated (SEP-2577) but remains in the specification for at least twelve months.